"I updated my agent an hour ago, so why can't this morning's session start a workflow run?" In Claude Managed Agents (beta), the answer is the session's age. It was created while the agent had the `coordinator` type, which can't start workflow runs (programs that run many agents in the background), and the later update doesn't change existing sessions. Create a new session with the updated agent to pick up the `multiagent` block of type `multiagent_20261001`. That type is not available on Amazon Bedrock.